**Why are my servers still at zero replicas after `helm upgrade`?**

*I stopped our autoscaled servers to restore self-hosted Claude Managed Agents on Kubernetes. I expected my usual `helm upgrade` to bring them back, but nothing started.*

That's the expected result for autoscaled servers. When you autoscale the servers on Kubernetes and stop them for an upgrade, a rollback, or a restore, the server's usual `helm upgrade` command leaves them at zero replicas. Starting them takes two runs in a row. On the first run, add `--set server.autoscaling.enabled=false --set server.replicas=2` to the command. Once the servers are ready, run the command a second time without those options, which turns autoscaling back on.